**Is there a way to get Claude working with our Sumo Logic account, and what would it actually let me do?**

Yes. The Claude marketplace lists a Sumo Logic plugin that connects Claude to your Sumo Logic environment. Once it is added, you work in natural language across four kinds of task: querying logs, investigating security insights, searching alerts, and managing operational dashboards. The listing names these areas Log Search, Cloud SIEM, Alerts and Dashboards. In practice you could ask Claude to run a log query over a time range, list insights of a given severity, find alerts from a named monitor, or update an existing dashboard.